# Test plan: what an edited history should return, model by model

A regression suite for a Claude API harness should cover the preserved-thinking *prefix check*, which verifies that the conversation before a replayed `thinking` block has not changed. The test is short: run a turn that produces thinking, edit an earlier message, and resend the history under each `prefix_mismatch_behavior` setting.

| Model | `"error"` | `"drop_block"` | Field unset | Observed |
|---|---|---|---|---|
| Claude Haiku 5.5 | 400 | `prefix_binding_mismatch` drop | `thinking_mismatch_allowed` entry | 2026-10-14 |
| Claude Fable 5.2 | 400 | `prefix_binding_mismatch` drop | 400 | 2026-11-25, Claude API |

**The unset column is where the models part.** Claude Haiku 5.5 recorded the failure and went on, which is called record-only mode. Claude Fable 5.2 returned a 400 with the field unset, both with and without the beta header. Claude Fable 5.2 and Claude Mythos 5.2 enforce the check on every account and offer no record-only mode, so only `"drop_block"` gets an edited history through.

**Do not assert a fixed result for Claude Fable 5.1 by analogy.** On that model a 400 is possible but not certain.

**A pass on Claude Haiku 4.5 proves nothing.** That model doesn't run the prefix check, so a harness that is green there can still fail on Claude Haiku 5.5.

**Mark Claude Opus 5.6 and Claude Sonnet 5.6 as documented but not yet observed directly.** Both are checked on every account. Their blocks also work only in the account that produced them or a linked one, so fixtures holding their thinking should be replayed from such an account.